**Will a new network setting break the other servers?**

After a merger, Beatriz supports three Claude Code sign-in servers. One is on a `10.x` address, one is in the parent company's own public block, and a test server has an unrelated public address. She is adding trust for the parent company's block and worries about side effects.

Each server is a Claude apps gateway, the self-hosted service between Claude Code and the model provider. The `gatewayInternalNetworks` managed setting (Claude Code v2.1.268 or later) affects only a gateway whose address falls inside a listed block. With a valid list, it changes nothing for the others. Sign-in to the gateway on the private address works as before. Sign-in to the test gateway, on a public address outside every listed block, is refused as before.

An invalid list is different: Claude Code then refuses new gateway sign-ins on that machine.